In Claude Academy's AI Fluency for K-12 Educators course, the step called "Make it yours" follows AI's drafting of the personal AI value document, a short statement of the educator's intentions, principles, and boundaries. The educator reads the draft carefully, fixes whatever doesn't sound like them, adds anything that is missing, and cuts anything that is not true.